**Stopped mid-afternoon with a deadline ahead**

Fatima writes internal tools at a logistics company and signed in to Claude Code with her Claude Enterprise seat. At three o'clock a "limit reached, resets at *time*" message appears, and her release is due that evening.

An Enterprise seat draws on a pool of usage included in the organization's plan, and that pool resets on a rolling window. The message itself tells her when her window resets, so she can plan around that time. Until then she has two options. She can run `/model` and switch to a lighter model, for example moving from Opus to Sonnet. She can also fall back temporarily to an API key, but only if her organization allows it. API key usage is pay-as-you-go, billed per token to the Console or cloud account that owns the key.